`/code-review ultra <PR#>` and `claude ultrareview <PR#>` run an ultrareview of a pull request in Claude Code. The repository is cloned in the cloud with the GitHub account connected to your Claude account. From v2.1.248, Claude Code asks the server, before it creates the cloud session, whether that account can reach the PR's repository. If it can't, the cloud clone would fail, so Claude Code refuses the launch. A refused launch doesn't spend a free run or bill usage credits.